Someone taking inventory of a bucket connected to Enterprise Frontier Safeguards (EFS, in beta) as customer-owned storage can expect up to three kinds of content. Safety Cases, Safety Notices, and the organization's Safety Case Responses are grouped as Safety Correspondence. A prompt and response copied in a form that the team can read is a Transcript. Prompts, responses, and model reasoning encrypted in Anthropic's format go by the name Sealed Safety Data.